**Perf metrics reported alongside quality**

Perf metrics in an eval of a Claude application are its cost and latency measurements. They should appear next to the quality results, for each variant, with absolute numbers shown first. Laid out this way, the quality-vs-cost and quality-vs-latency trade-offs are visible instead of implied. Pass rate by itself rarely answers the real question, which is what quality is available for what cost and latency.